**After moving to Claude Code 2.1.81, the "clear context" choice vanished from plan mode. Did something break? Also curious whether that version helps with my MCP server, which lacks Dynamic Client Registration.**

Nothing broke. Claude Code 2.1.81 changed plan mode to hide the "clear context" option by default. You can restore it with this setting:

```json
"showClearContextOnPlanAccept": true
```

The release is relevant to your server too. It updated MCP OAuth to support Client ID Metadata Document, abbreviated CIMD and also identified as SEP-991. That support is meant for servers without Dynamic Client Registration, which matches the situation you describe.